# Troubleshooting MCP directory listings and tool refreshes (TypeScript Agent SDK)

Two tools in the TypeScript Agent SDK report on MCP servers. `ReadMcpResourceDirTool` lists a directory resource, and `RefreshMcpTools` re-queries servers for their tool lists.

**Nested resources are missing from a listing.** `ReadMcpResourceDirTool` returns only direct children, in a `resources` array of `uri`, `name` and optional `mimeType`. An entry whose mimeType is `"inode/directory"` is a subdirectory, and its contents are not part of this result.

**A big directory looks too short.** Large listings can omit children. The optional `leftOut` number says how many were dropped, and it requires Claude Code v2.1.339 or later.

**The directory could not be listed.** Read `error` on `ReadMcpResourceDirOutput`, which holds a human-readable message when the server failed to list it.

**The tool list did not change after a refresh.** `RefreshMcpToolsOutput` is an array with one entry per server, each naming its `server`. Check `status`:

| `status` | Meaning |
|---|---|
| `refreshed` | The re-queried list was applied. |
| `error` | The re-query failed, and the earlier tool set stayed in place. |
| `not_connected` | There is no live connection to query. |

An entry's optional `error` string explains why the refresh failed or why the server was unavailable.

**You need to know what a refresh changed.** The optional `added` and `removed` arrays name the tools that this refresh brought in or took away, and `toolCount` gives the number of tools now available from that server.